**Fixing `Each tunnel has its own domain`**

`Each tunnel has its own domain` is a setup error for MCP tunnels in Claude Enterprise that concerns two values, the tunnel ID and the tunnel domain. Open the tunnel's page in claude.ai and compare both with your configuration, then correct the one that is wrong. If both already match, setup stored a wrong value, and the stored tunnel domain or ID has to be corrected.